**Merch Maker: custom merchandise designed in conversation**

Merch Maker is a plugin listed on the Claude marketplace at claude.com/marketplace/plugins/merch-maker, where it carries the tagline "Turn an idea into merch". Merch, short for merchandise, here means branded goods such as shirts and hoodies. The plugin designs these items together with the user, and the design work takes place directly in the chat.

The listing describes the intended audience as people and teams who want branded merch without a design tool or a print vendor. It gives three examples: a company ordering for its staff, a club or event organiser, and someone making a gift.

Work begins with a request. According to the listing, a user can ask for something like shirts for a team, hoodies for an event or a gift with a logo. Merch Maker then suggests products and reads the user's brand, which it takes either from the user's website or from a logo that the user uploads. From these inputs it prepares design options on real products, and every option comes with a price.

The range of possible answers has a stated limit. The listing says that Merch Maker offers only products and designs that it can actually make. When a request names something that Merch Maker does not sell, the user receives a plain answer together with the closest products that it does sell.